A field inspector left her laptop on a train while still logged in to Claude. She calls her administrator, who wants to cut off every open login that she has, without working out which devices and apps she used.

Claude for Government handles this from the Users page. Release 2026.09.16.1 added **Sign out everywhere** to each member's row menu there, and the action ends all of that member's sessions. The administrator finds the inspector's row, opens its menu, and selects **Sign out everywhere**.

The action leaves a record. The Compliance API, which returns activity events, logs it as `user.sessions_revoked`. Anyone looking it up later should know that release 2026.10.14.1 limited the Compliance API to the most recent 30 days of activity.